# Worked Example: Preparing to Run the Observability Agent

A developer wants to work through recipe 02 of the Claude Agent SDK cookbook, "The Observability Agent", found in Anthropic's claude-cookbooks repository. The recipe links an agent to outside systems through the Model Context Protocol (MCP) so that it becomes an active participant in DevOps workflows. It relies on the Git MCP Server, whose 13+ tools cover repository analysis and version control, and the GitHub MCP Server, whose 100+ tools cover the GitHub platform.

With uv installed, she fetches the project and builds its environment, which gives her one kernel that can run every notebook:

```
git clone https://github.com/anthropics/claude-cookbooks.git
cd claude-cookbooks/claude_agent_sdk
uv sync
```

Two credentials come next. For the Claude API key, she logs in at platform.claude.com, clicks "Get API keys" and copies the key. Recipe 02 also calls for a GitHub Personal Access Token, so she creates a "Fine-grained" token and leaves the default options in place, meaning public repos and no account permissions. Both values belong in her `.env` file, with the Claude key pasted after the first equals sign and her token replacing the placeholder:

```
ANTHROPIC_API_KEY=
GITHUB_TOKEN="<token>"
```

One requirement remains, which is to confirm that Docker is running on her machine.

The notebook, `02_The_observability_agent.ipynb`, then takes her through real-time monitoring, where CI/CD pipelines are analyzed and failures detected. It continues with incident response through automated root cause analysis, and with production workflow automation that goes from monitoring to actionable insights. The matching companion code is in `observability_agent/`.